**Holding tool execution until the stream has ended properly**

Booking a hotel from arguments that were cut off mid-stream is the kind of mistake a streaming client has to rule out. With strict tools (`strict: true`) on the Claude API, collect the calls first and look at how the stream finished. An `error` event, or any stop reason besides `tool_use`, means the final call could be partial and that closed blocks should not be executed either. Go ahead only if you saw `message_stop` at the end and the stop reason reads `tool_use`.